In a design review for a furniture-rental site, the tech lead looks at the long redirect that starts a Claude account login. She would prefer that its values never reach the browser and asks what that would take.

By default, Step 1 of Sign in with Claude puts the client ID, redirect URI, scopes, `state`, `nonce`, and code challenge in the query string of `https://auth.claude.com/oauth/authorize`, and the browser is redirected there. The option for keeping the URL's values out of the browser is a pushed authorization request.

Choosing it changes Step 1 and has one stated cost: it adds a request from your back end. The team weighs that extra call against the lead's preference. The PKCE code verifier isn't a factor, since it stays out of the URL already. Sign in with Claude is in beta, and its behavior can change.